The progress tracker in a catering company's booking tool shows either "done" or "failed" after it adds Claude to an event's Slack channel. A third state is missing.

A setup request in the Claude Tag API (beta, Claude Enterprise organizations only) has two steps: it sets the channel up, then applies the settings. A channel setup error means that only the first step succeeded. The response carries the new channel's ID in `error.details.slack_channel_id`, so after `slack_channel_set_up_settings_refused` or `slack_channel_set_up_environment_not_found` the tracker can show "set up, settings pending" and keep that ID. The exception is `slack_channel_set_up_settings_conflict`, status `409`. There, an overlapping change might have removed or replaced the channel, so the tool shouldn't rely on the returned ID and should send the setup request again if it's still needed.